Forty branch channels at a public library consortium need Claude to reach an interlibrary loan service that the workspace forbids. The developer would rather not attach anything forty times and wonders whether a company-wide Slack default would do.

It wouldn't. Claude Tag's Agent Proxy, in an Anthropic-hosted environment, checks Bundles (which hold allow entries, block entries and credentials) by attachment level. Slack defaults cover every workspace, but they come third, after channel and workspace Bundles and ahead of organization-wide ones. The workspace's block entry would match first and refuse the request.

A rule in claude.ai that applies one Bundle in many channels fits better. A Bundle applied by such a rule counts at the first level, the same as one attached directly to each channel, so its allow entry is found before the workspace's block. The Claude Tag API is a beta for Claude Enterprise organizations.